An engineer on a pharma data team wants a simple way to tell whether an automated drug-competitor analysis has finished before she forwards the report.

In the asset-comps skill from Anthropic's anthropics/life-sciences repository, the file to check is `progress.json`. It is the required loop-control file, written after every phase or revision. While work is under way, `complete` is false and no output file is named yet:

```json
{
  "complete": false,
  "output_file": null,
  "current_phase": "enumeration",
  "iteration_notes": "[running log of what each phase did and the choices made]"
}
```

A finished run looks like this:

```json
{
  "complete": true,
  "output_file": "competitive_map.md",
  "current_phase": "synthesis",
  "iteration_notes": "[the notes so far, with this phase's added]"
}
```

She waits for `complete` to read true, then takes the file named in `output_file`. Until then, `current_phase` tells her which phase the run has reached.